**Q: I've always treated `input_tokens` as the size of my whole prompt. Since I started using prompt caching with the Claude Messages API, my totals don't add up. Why?**

`usage.input_tokens` is only one of three parts. The total input tokens of a request are the sum of `input_tokens`, `cache_creation_input_tokens` (input tokens used to create the cache entry) and `cache_read_input_tokens` (input tokens read from the cache).

```json
{"input_tokens": 50, "cache_creation_input_tokens": 200, "cache_read_input_tokens": 3000}
```

With these `usage` values, the request's total input is 50 + 200 + 3000 = 3250 tokens. The two cache fields are typed as number or null, so handle null when you add them up.